**I thought a `task_id` only ever started once, but my TypeScript Agent SDK app got two `task_started` messages with the same one. How do I separate them?**

A task can run again under the same `task_id`, for instance when Claude resumes a subagent. Each run gets a new `run_id`, a field available on Agent SDK v0.3.292 or later:

```json
{"subtype": "task_started", "task_id": "a5c2e8f41b09d7a36", "run_id": "0mubbs7i8-6f0c2d41"}
{"subtype": "task_notification", "task_id": "a5c2e8f41b09d7a36", "run_id": "0mubbs7i8-6f0c2d41", "status": "completed"}
{"subtype": "task_started", "task_id": "a5c2e8f41b09d7a36", "run_id": "0mubc18m1-b7719e05"}
```

One run's `task_started`, `task_progress`, `task_updated` and `task_notification` messages all have the same `run_id`. You'll also find it on the run's entry in each `SDKBackgroundTasksChangedMessage`, and as `runId` on the origin of the user message that delivers the run's notification.